Ingrid manages a fleet of laptops for an architecture studio. The team only charts Cowork usage counts, so she wants events without prompt or response text. She pushed the device setting with a blank value and is unsure it did anything.

The setting is `otlpContentCapture`, the managed configuration key that chooses what content Cowork's OpenTelemetry events carry on a device (monitoring is on Team and Enterprise plans). She deploys it with her device management tool to the managed configuration location for each operating system. A blank value is the mistake: Claude Desktop reads an empty string as if the key weren't set. To list no content, the value must be an empty list, written as these two characters:

```
[]
```

The key takes effect when Claude Desktop restarts, so users need to restart the app before Ingrid checks her collector.